**Q: Can I approve the whole catalog refresh once and let it run? I have hundreds of products and clicking yes over and over sounds tedious.**

A: The `seo-ai-visibility` skill in Anthropic's Small Business plugin is not built that way. Its catalog refresh applies changes in batches of 20 to 25 products, and every batch needs its own yes from the owner. Before the first batch, Claude shows three full before-and-after examples and gets agreement on the rewrite pattern. The skill's reasoning is that a pattern that looked fine on three samples but is wrong across 400 products means "a very long afternoon of undo," while fixing the approach on three products costs nothing. Each batch prompt lists what will change and ends with a question such as "Apply these 25?"